An automation engineer named Lindiwe has a pipeline step that changes a teammate's role in a workspace. One run ends with HTTP status 403, and her alert prints nothing but that number.

The step uses the Claude API's Update Workspace Member endpoint, `POST /v1/organizations/workspaces/{workspace_id}/members/{user_id}`. One of the specific errors this endpoint can return is `sandbox_egress_restricted`, and it arrives with HTTP status 403. The code is found in the response body, as the value of `error.details.error_code`.

Lindiwe updates the step so that on a 403 it reads `error.details.error_code` and includes `sandbox_egress_restricted` in the alert when that is the value. The endpoint's other listed code, `workspace_member_limit_exceeded`, comes with status 400 instead. The general HTTP errors that any method can return remain possible too, so she handles those separately.